Step 1 of the reg-gap-analysis workflow, in Anthropic's ai-governance-legal plugin (anthropics/claude-for-legal), is "Scope the regulation". It asks three questions before any comparison is made: "Does it apply?", "When?" and "What's actually new?" The skill says the builder/deployer distinction matters a lot here, since many AI regimes place different obligations on the entity that develops or provides an AI system than on the entity that deploys or uses it. Claude is told to research which role the company occupies under each regime's definitions.